**Computer toolset desktops: no credentials, no host mounts**

The computer toolset (beta, Claude Python and TypeScript SDKs) lets Claude work a desktop's mouse and keyboard through your driver. On anything other than a throwaway machine, give each session its own container or VM with minimal privileges. Leave credentials out of it, mount nothing from the host, and install just the applications that the task calls for. The program that makes Claude API requests should live outside that container or VM.